**What decides what I can do in our company's Claude account?**

*My coworker sees settings in Claude that I don't. We're on the same Team plan. Why?*

Your role explains the difference. In a Claude Team or Enterprise plan account, each person's role determines what they can see and do. There are four built-in roles: User, Admin, Owner and Primary Owner. Each role comes with its own set of permissions covering areas such as billing, membership management, integrations, security and data controls, and usage analytics. If your coworker is an Owner and you are a User, for example, they can reach billing and integration settings that are closed to you. Enterprise plans also offer custom roles, where access comes from the roles assigned to a member's groups.